A team building a restaurant-booking assistant on Claude Platform on AWS has registered its own AWS KMS key with the organization. Its deployment role holds `RegisterKey` and `UpdateKey`, yet it cannot make the staging workspace use that key.

Registering a customer-managed encryption key (CMEK) and attaching it are authorized separately. On Claude Platform on AWS, attachment counts as a workspace operation, covered by `CreateWorkspace` or `UpdateWorkspace` in the `aws-external-anthropic` namespace. Because staging already exists, the role needs `UpdateWorkspace` (`POST /v1/organizations/workspaces/{id}`).

A second set of permissions applies to the key itself. Whichever principal performs the attachment must hold these three on that KMS key:

```text
kms:DescribeKey
kms:Encrypt
kms:Decrypt
```

The deployment role therefore needs both the workspace action and the three KMS permissions.